**What happens to a running tool call when I hit Ctrl-C on an `ant` worker?**

Ctrl-C sends SIGINT, and the `ant` CLI worker for self-hosted Managed Agents sandboxes (beta) handles that signal itself. It cancels the tool call that is in flight, posts an error result for that call, and marks the work item `stopped`. SIGTERM, the signal to use when stopping a worker cleanly, gets the same treatment. You don't need a wrapper script or any signal setup for the CLI. You do still need to let it finish before any hard kill, because a killed process runs no teardown at all.